**Q: Is allowlisting a domain enough to get rid of Claude's link confirmation in an MCP App?**

No, two conditions must hold together for a connector published in the Connectors Directory. First, the destination has to be on the allowlist, which you declare in the **Allowed link URIs** field of your directory listing. Second, each `ui/open-link` request, the message your MCP App sends to have Claude open a URL, has to come after a real user gesture in the app, such as a button click. An allowlisted link fired on a timer doesn't bypass the **Open external link** modal, and a clicked web link to an unlisted hostname still shows it. Custom connectors and locally configured servers can't declare an allowlist at all.